Hana wrote a class that should print a line when screen sharing starts in her sales team's demo tool. It compiles, but she never handed it to anything, so nothing prints.

In the Zoom Windows Meeting SDK, a listener has to be registered with its feature's controller, the object that gives access to that feature. The Zoom plugin in anthropics/knowledge-work-plugins shows the two lines for screen sharing in its Windows guide:

```cpp
IMeetingShareController* shareCtrl = meetingService->GetMeetingShareController();
shareCtrl->SetEvent(new ShareEventListener());
```

The first line asks `meetingService`, the `IMeetingService` object, for the share controller. The second passes a new `ShareEventListener`, a class that inherits `IMeetingShareCtrlEvent`, to `SetEvent`. Registration matters because the SDK keeps the listener and calls its methods, including `onSharingStatus`, when events occur. The guide's general recipe also advises checking a controller for `nullptr` first.